A change in a startup's hypothesis is the cue to redo market research and competitive mapping. Discoveries continue after the Idea stage, through the minimum viable product (MVP) stage and the Launch stage, so a single early pass at studying the market and competitors is not enough. This guidance on repeating the exercises comes from Anthropic's guide for founders, "The Founder's Playbook: Building an AI-Native Startup."